An insurance claims app has stored a policy PDF, a photo of a dented car, and a dataset of repair prices with Anthropic. The developer holds three IDs and is unsure where they belong in a request.

In the Messages API, a file uploaded with the Claude Files API is referred to by its `file_id` inside a content block of type `document`, `image`, or `container_upload`. The policy PDF goes in a `document` block, the photo in an `image` block, and the dataset in a `container_upload` block, which sends it to the code execution tool. This Python SDK call uses the policy, with `file_id` holding the ID from its upload:

```python
response = client.messages.create(
    model="claude-opus-5-6",
    max_tokens=1024,
    messages=[
        {
            "role": "user",
            "content": [
                {"type": "text", "text": "Please summarize this policy."},
                {
                    "type": "document",
                    "source": {"type": "file", "file_id": file_id},
                },
            ],
        }
    ],
)
```